`com.anthropic.core` is a package in the Anthropic Java SDK for the Claude API that contains `JsonValue`, `JsonField` and `JsonSchemaLocalValidation`. `StreamResponse` shares the prefix but sits one level down: its fully qualified name is `com.anthropic.core.http.StreamResponse`. The import for that class therefore has an `http` segment that the three JSON types lack.

```java
import com.anthropic.core.JsonValue;
import com.anthropic.core.JsonField;
import com.anthropic.core.JsonSchemaLocalValidation;
import com.anthropic.core.http.StreamResponse;
```